**The `storage.status` map in Google-managed project data controls**

`status`, inside an enabled `storage` control, reports how customer-owned storage stands in each region of a Google Cloud project that uses Claude on Google Cloud's Agent Platform. It comes back from the Claude API's beta Get Google-Managed Project Data Controls endpoint, keyed by region code such as `us` or `eu`. Each entry has a `type` of `not_configured`, `pending`, `active`, `failed` or `suspended`. A region that your organization is not offered may have no entry, and Anthropic may add regions.